**Q: My integration test sends a question during a running script, then asserts that the next thing back is the agent's answer. It's flaky. Bug on my side?**

The assertion assumes timing that isn't promised. In Claude Managed Agents with async tools (beta, header `managed-agents-2026-04-01`), the agent can read a `user.message` and respond before its scripts end, or it can read the message later. Its reply might not come until a script gives output.

There is also a case where the answer may not show up at all. If the agent starts a script or a wait in the same response as its reply, that reply might never reach your client as an `agent.message` event. The test should tolerate a reply that is early, late or absent.